**Ask the agent, or wait it out**

Suppose an attempt to reconfigure a session's MCP servers in Claude Managed Agents (beta) returns a 400 error because a workflow run hasn't ended. Interrupting looks tempting, but the retry would fail too, since an interrupt ends no run. If the runs are worth finishing, do nothing until all of them are over, then update while the session is `idle`. If they can be abandoned, tell the agent to stop them; that request travels in a `user.message` event.